# Worked Example: Ordering and Numbering Variants in PLAN.md

Suppose a team uses the `skill/templates/PLAN.md` template from Anthropic's single-agent-loop-kit to plan three changes to a multi-agent system: one merge of subagents that always run together, and two folds, each turning a subagent into a skill and tools in the main agent. The team and its results are hypothetical.

**Ordering.** The worklist puts merges first, folds next and as-tool changes last, with the highest traffic first inside each group. The merge therefore becomes item 1, the busier fold item 2 and the quieter fold item 3. Each takes one line:

```markdown
- [ ] 1. `<change>` · variant: · compared with: · result:
```

The variant field is empty at this point, because variants are numbered in the order the changes are made and a number is entered only when a change starts. Had the person chosen to work out of order, the worklist would say so.

**Item 1** starts and becomes `v1`. Its block in the Changes part is headed with the item number, the change, the variant and its branch or commit, and opens with the `compare.py` table, with tokens used beside the estimate. The decision is keep.

**Item 2** becomes `v2` and is compared with `v1`, the last variant kept. The decision is revert. The block notes who decided and when, then what was left open.

**Item 3** becomes `v3`, since a reverted variant keeps its number. It is compared with `v1`, because `v2` is skipped. Its block will also end in one of three decisions: keep, fix or revert.